**Q:** Need a copy-paste cURL for linked-customer status in Claude Platform OAuth (beta). Headers included, please.

**A:** Swap in your own user profile ID and client ID:

```bash
curl "https://api.anthropic.com/v1/user_profiles/uprof_01HV9Z?oauth_app_id=clid_01ABcDeFgHiJkLmNoPqRsTuV" \
  -H "authorization: Bearer $ANTHROPIC_AUTH_TOKEN" \
  -H "anthropic-version: 2026-10-21" \
  -H "anthropic-beta: user-profiles-search-2026-08-30"
```

Here `ANTHROPIC_AUTH_TOKEN` contains the access token of your app's operator service account, which you get from your workload through Workload Identity Federation. Limit where you define it: set the variable only in the place where cURL runs. If the Anthropic SDK or CLI found it in their environment, they would use it in place of federation.